**I'm writing unit tests for the "nothing to do" cases of our Security posture reconciler. Which combinations are a Match?**

In the Compliance API's Security posture daily check, compare each control's newest stored activity with its response entry, reading a `null` `state` as `in_force`. These give Match:

- `attested`, `changed`, or `renewed`: `attested_at` equals `created_at`, `state` is `in_force`, and the two `status` values pair (for example, `attested_completed` with `completed`).
- `cleared`, or no activity: `attestation` is `null`, unless `status` is `failed` with a `null` `current_value`, which is Look into when the newest activity is missing or isn't `control_failed`.
- `lapsed` with `completed` or `control_failed`: `attestation` is `null`.
- `lapsed` with `accepted_risk`: `attestation` is `null`, or it has the earlier activity's time with `state` `check_passing` or `setting_changed`.